Children have vulnerabilities and needs in digital spaces that are unique to them, and Anthropic recognizes this. To make the digital environment safer and to reduce risk, Anthropic describes safeguards that organizations should implement when their products incorporate its API(s) and minors interact with those products directly. Those safeguards make up Anthropic's Guidelines for Organizations Serving Minors.